A purchasing manager sees too much raw material on the shelves and storerooms full of spare parts that may be duplicates. TAMKO Building Products worked on both problems, as CEO David Humphreys described to Anthropic. For raw materials, he said Claude helped set smarter reorder points than TAMKO's ERP system could, cutting inventory by $2.5 million in a pilot group, with $5 to $6 million more expected. Maintenance parts were a problem TAMKO had tried to solve for more than 50 years. Its people analyzed 61,000 part numbers across every plant to find duplicates and items no longer needed. Humphreys added that non-programmers at TAMKO were building their own tools to move parts between plants and cancel orders the company did not need.